**Q: We use outside consultants a lot. I'm guessing the triage-nda skill checks that an NDA lets us share information with them, not just with employees?**

It does. The permitted-disclosures check in the triage-nda skill of Anthropic's Legal plugin looks for four rights. One is sharing with contractors, advisors and professional consultants, provided they are under similar confidentiality obligations. Another is sharing with employees who need to know. A third is sharing with affiliates, if that is needed for the business purpose. The fourth is disclosing as required by law or regulation. For your consultants, the condition that matters is being bound by confidentiality obligations similar to those in the NDA.